Split-horizon DNS is a setup in which a hostname resolves differently inside a network than outside it. It can break a claude.ai MCP connector while local tools keep working. The Claude Code CLI and `curl` connect from the developer's own machine, whereas claude.ai connects from Anthropic's servers and may receive a private IP for the same hostname. Claude rejects addresses that aren't globally routable, so the connector fails with "Couldn't reach the MCP server."